**I'm new to Kubernetes and setting up the egress gateway for self-hosted Claude Managed Agents. Where do I find the value for `apiServerCIDRs`?**

Ask the cluster for its API endpoint:

```bash
kubectl get endpoints kubernetes -n default
```

The output shows both the endpoint's addresses and its port. The addresses are what you enter under `egress.gateway.apiServerCIDRs` in `cma-values.yaml`, the values file that turns on the sandboxes' side of the gateway (the proxy between sandboxes and the internet). An entry looks like `203.0.113.10/32`.

Look at the port as well. When it is anything other than 443, set `egress.gateway.apiServerPort` too. One exception applies: on clusters where Amazon VPC CNI enforces network policy, `apiServerPort` stays at `443`.